**Our lab does RNA-seq, some variant calling and a bit of ATAC-seq. Would the Bio-Research plugin for Claude handle those, and only on our own data?**

Anthropic's Bio-Research plugin has a Nextflow Pipelines skill that runs nf-core bioinformatics pipelines matching all three. The rnaseq pipeline handles gene expression and differential expression. The sarek pipeline does germline and somatic variant calling on WGS/WES data. The atacseq pipeline performs chromatin accessibility analysis. You are not limited to your own files, because the skill works on local sequencing data or on public sequencing data from GEO/SRA.